The minimum cacheable prompt length is the size a prompt has to reach before prompt caching can apply to it. On Claude Haiku 5.5 that minimum is 512 tokens. Token counts on this model come from the newer tokenizer shared with Claude 4.7 and later models, so the same text counts as approximately 30 percent more tokens than on Claude Haiku 4.5. For prompts up to 100,000 tokens, a cache read on Claude Haiku 5.5 costs $0.01 per million tokens.